**Q: Suppose I want Anthropic to check something extra in my Okta token before granting Claude API access. Where do I add it, and what reads it on the other side?**

Add it in Okta as a custom claim. Open your custom authorization server's **Claims** tab and add the claim to the access token. On the Anthropic side, the Workload Identity Federation (WIF) federation rule, which decides which tokens can be exchanged for an Anthropic access token, can check that claim in either of two ways: through the rule's `claims` map, or through a `condition` written in Common Expression Language (CEL). Custom claims are optional. They give you finer-grained scoping than matching on the service app's Client ID and the audience alone.